**Empty chat panel where a mod should draw**

If a Claude Code mod (a plugin whose hooks can draw interface elements) displays in the terminal but leaves VS Code's chat panel unchanged, an outdated extension is one cause to rule out. Open the Extensions view in VS Code, read the Claude Code extension's version, and update it from there if needed. Drawing for mods in the chat panel begins at extension version 2.1.299. One exception raises that minimum: a session that skips the feature-flag fetch gets no drawings from extensions below 2.1.304.